# Modeling a row 10 placeholder as a small state machine

An engineer implementing the daily Security posture check, which compares SIEM-stored Compliance API Activity Feed attestations with the Security posture endpoint's results, needs a record for row 10 of the decision table. That row covers a response entry with an `attestation` for which no matching activity is stored. The record, called a placeholder, can be described in language-neutral terms.

```text
key:     control (controls[].id) + attestation.attested_at
fields:  status, state, "no activity" marker, resolved flag
source:  the response entry
```

The two-part key is specific to row 10. Placeholders for row 9 (an accepted risk while the check passes), row 11 (a missing `control_failed` attestation), and row 15 (most likely cleared) use the control alone.

When the decision table evaluates the control, it treats the record as an `attested` activity at that `attested_at`, with the value that pairs with its `status`, if one does. For example, `attested_completed` pairs with `completed`.

Transitions:

| Event | Effect |
| --- | --- |
| A run shows the attestation | Copy the current `status` and `state` |
| An activity arrives with `created_at` equal to `attested_at` | Swap the placeholder for the activity |
| Two runs in a row lack the attestation | Resolve |
| Organization not read, or `not_evaluated` | Leave the two-run count unchanged |
| The attestation returns after resolution | Reopen the same record |

Resolution raises a review flag unless a newer stored activity or an unresolved row 10 mismatch for the control accounts for it, or both runs show `descriptive`. Because a returning attestation reopens the original placeholder, keep resolved records so that you can look them up by key.